# Decision guide: should this Claude Code session use Code Mode?

Code Mode is an experimental Claude Code feature, off by default, in which Claude writes JavaScript that makes several tool calls in one step. Answer these questions before you start a session with it.

**Does the task involve many related tool calls?** If so, it is a good candidate. Typical fits are an edit repeated over many files, a search whose output should be filtered before Claude reads it, and several independent commands that can run simultaneously.

**Will you need a feature that Code Mode lacks?** Remote Control, Claude in Chrome, computer use, and MCP events can't be used. Connectors also can't send files through file transfers. A task that depends on any of these belongs in a session with the ordinary tools.

**Will the session have to move?** A Code Mode session can't be moved to the Desktop app or turned into a background session. Running `/fork` can't start a background copy of it either.

**How will you resume it?** Resuming works only with Code Mode on. There is also a provider restriction: once a Code Mode session has run with a Claude subscription or a Console account, you can't resume it on a cloud provider such as Amazon Bedrock.

**How long will the work run?** Unless code can run in the background, you wait for each piece of code to finish, and it stops after ten minutes.

| Situation | Choice |
|---|---|
| Rename a setting across many files, all in the terminal | Try Code Mode |
| Use Claude in Chrome during the task | Ordinary tools |
| Start in the terminal and continue in the Desktop app | Ordinary tools |